**Decision Guide: Does Oracle's AIDP Plugin Cover Your Task?**

This guide matches common jobs against the marketplace listing of the Oracle AI Data Platform Workbench Engineer Agent. The plugin is a 37-skill agent for Claude Code, made by Oracle and found in the Claude plugin marketplace. It operates the whole Spark/Delta lakehouse of Oracle AI Data Platform (AIDP) Workbench through natural language, so the first question is whether your lakehouse is on AIDP Workbench. If it is, find your task below.

| Your task | What the listing says the plugin does |
|---|---|
| Bringing data in | It ingests files. |
| Checking data | It profiles data and sets quality rules. |
| Building a pipeline or fixing a broken one | It authors and repairs pipelines. |
| Getting compute | It provisions clusters. |
| Tracking down a fault | It debugs via the Spark UI. |
| Administering the platform | It governs roles, the credential store, Delta Sharing and audit logs. |
| Working with code and models | It covers native Git, bundles and MLOps/MLflow. |

The rows fall into three groups. The first five are data engineering work, from file ingestion to debugging in the Spark UI. The sixth is governance, which Oracle's listing breaks into four areas: roles, credential store, Delta Sharing and audit logs. The last row holds the additional coverage, namely native Git, bundles, and machine learning operations (MLOps) paired with MLflow. A team whose work spans all three groups will find each of them listed for this one plugin.